Results from tagging Claude in Slack get more useful when Claude has more sources to join together. What supplies those sources is the channel's set of connections, the Claude Tag term for tools like GitHub or Drive that an admin linked for that channel. Granting broad access this way doesn't put anyone's personal data on display, because the connections are scoped to the identity of the agent.